On Monday a marina-management company took shell access away from its berth-report agent. On Tuesday the logs still show shell commands.

An agent update on Claude Managed Agents (beta) reaches only new sessions. Three other places can keep the old tools alive:

- **Deployments.** Each one pins an agent version. Point every deployment at the new version.
- **Agents that list this one.** An agent that names it in the `predefined_agents` (java, php: `predefinedAgents`; csharp, go: `PredefinedAgents`) list of `subagents` or of `workflows` keeps the version it pinned. Update that agent as well.
- **Existing sessions.** Update each session's tools directly. The session must be `idle`, and the update replaces the whole `tools` array.

The developer should check all three, since finding one cause does not rule out the others. A deployment left on the old version keeps starting sessions that hold `bash`.